**Q: We changed a customer's EFS user profile twelve days ago, and now another team wants to change it again. Allowed?**

Not yet. When you offer Enterprise Frontier Safeguards (EFS) on Claude to your own customers, called end customers, the expectation is that an end customer's user profile doesn't change at all. Where a change is needed, the ceiling is one change in any 30-day period.

A second change twelve days after the first would put two changes inside the same 30 days, so the other team has to wait. It's worth asking whether the change is needed in the first place, since leaving the profile unchanged is the intended default.